**Inspector is open in front of me and I'm lost. Which buttons lead to a token for Claude's MCP connector?**

Assuming you launched the MCP inspector with `npx @modelcontextprotocol/inspector` (Node.js required), follow this order:

1. In the left sidebar, set **Transport type** to **SSE** or **Streamable HTTP**.
2. Enter the MCP server's URL.
3. In the right area, click **Open Auth Settings**, which follows **Need to configure authentication?**.
4. Click **Quick OAuth Flow** and authorize on the OAuth screen.
5. In the **OAuth Flow Progress** section, follow the steps and click **Continue** until **Authentication complete** appears.
6. Copy the `access_token` value.

That token is meant for testing. Paste it into `authorization_token` in the server definition that you send through the MCP connector, the beta Messages API feature for remote Model Context Protocol servers.